Previewing delta order metrics and the subscriptions in an order is handled by `POST /commerce/order/preview` (`createOrderPreview`) in the Zoom Commerce API. A subscription order for a Zoom partner is created with `POST /commerce/order` (`createOrder`). For lookups, `GET /commerce/orders` (`getAllOrders`) returns all of a partner's orders and `GET /commerce/orders/{orderReferenceId}` (`getOrderDetails`) returns details by order reference ID. The Zoom plugin in anthropics/knowledge-work-plugins lists these four as the Order tag.